A developer new to the Claude API might ask how to assign Claude's reasoning an exact number of tokens. That approach exists, but it is deprecated and tied to earlier models. To change how readily and how deeply Claude thinks, the Claude API offers the effort setting. The fixed-budget style that the developer had in mind goes by the name extended thinking.